A blocked connector's full server address cannot be rebuilt from a Connector Request Block, because the path and query are never returned. The beta Connectors API, open only to Claude Enterprise organizations, gives just scheme://host[:port] in `directory_connector.url`. Parsers should allow for null there in three cases: a delisted connector, a listing with no URL, and a listing whose URL is chosen when the connector is enabled.